A combinatorialist has two jobs for an automated proof attempt. One is a conjecture with three parts. The other is a loose request to strengthen a published paper. He asks what each run will treat as its target.

In the math-proof plugin's siege skill (`/math-proof:siege`), the judge sub-agent's plan brief tells it to write exactly one `[GOAL]` line in the claims ledger in round 1. For the conjecture, the problem fixes the claim, so the goal is the whole claim as posed, all three parts.

The paper is an open-ended task, the kind the brief describes as improving, extending or strengthening a given work, or finding a significant result about something. There the judge chooses the goal in round 1: one precise statement, the most significant result it judges the attempt can establish. It records that statement as the `[GOAL]` line, OPEN until settled.